A freelance backend developer, Kwame, gets a review back listing a dozen issues, each with a number beside it. One is marked 94 and another 40, and he needs to know whether either is serious enough to fix before he commits.

The numbers come from `code-reviewer`, the general review agent in the PR Review Toolkit plugin, which checks CLAUDE.md compliance, style violations, bugs and code quality. It scores issues from 0 to 100, and scores of 91-100 count as critical. Kwame's 94 falls in that critical band, while the 40 does not. The plugin's tips advise addressing critical issues first and running the agent again after fixes to verify them. A request such as "Review this code before I commit" triggers the agent.